Running a Claude Managed Agents session against one known agent version takes an ID plus a version number, not an ID alone. In Go these are `agent.ID` and `anthropic.Int(agent.Version)`, set on `anthropic.BetaManagedAgentsAgentParams` and passed through the union variant `OfBetaManagedAgentsAgent`. Releases up to and including Go SDK 2.16.0 use the plural `OfBetaManagedAgentsAgents` instead.

```go
pinned := &anthropic.BetaManagedAgentsAgentParams{
    ID:      agent.ID,
    Version: anthropic.Int(agent.Version),
}
ref := anthropic.BetaSessionNewParamsAgentUnion{OfBetaManagedAgentsAgent: pinned}
```